One extra streaming attempt is the most Claude Code gives a stalled response stream. It aborts the stalled connection and streams the request again in two situations: the headers came back but nothing of Claude's response followed, or Claude completed its thinking and then started no text or tool call. When a second stall occurs after thinking and before any text or tool call, the turn ends with the message `The response stalled before a response was produced`.